Claude Mythos 5.1, offered only to verified organizations, runs safeguards that depend on the access program, so its responses can end with `stop_reason: "refusal"`. Its predecessor, Claude Mythos 5, ran no safety classifiers and never returns that value. Changing the model ID from `claude-mythos-5` to `claude-mythos-5-1` therefore calls for adding a refusal path. Claude Mythos 5 had in turn succeeded the invitation-only `claude-mythos-preview`.